An application handling Claude API responses can recognize a request about stored files by its `name` field, then read `input` to learn what is wanted. Here, `command` is `view` and `path` points at the top directory:

```json
{
  "type": "tool_use",
  "id": "toolu_01C4D5E6F7G8H9I0J1K2L3M4",
  "name": "memory",
  "input": {
    "command": "view",
    "path": "/memories"
  }
}
```

The `id` identifies the call. A `tool_use` block named `"memory"` is a call to the memory tool, offered on Claude 4 and later models.